The Zoom Meeting SDK for Web requires a JWT signature for both of its integration options, the full-page Client View and the embeddable Component View. That signature is generated by a backend server and passed to the join call as `signature`. The Zoom plugin's `zoom-meeting-sdk-web` skill marks the authentication endpoint as required and warns: "Never expose your SDK Secret in frontend code!"